Which EDR (endpoint detection and response) package Claude's virtual machine handled, and who signed it, is described in Claude Desktop's install events according to the VM's own account. On completed and failed events alike, the signing vendor is `edr_vendor_id`, and whether a signature check supports it is `edr_vendor_verified`. The SHA-256 hash of the VM's copy is `edr_package_sha256`. The key list that matched, either `production` or `test`, is `edr_root_kind`. For the signature's expiry time in Unix seconds, look at a completed event, where it appears as `edr_signature_expires_epoch_s`.